The Claude for Law School Clinics README instructs a clinic to confirm the data retention and training policies of its Claude account tier before real client use. Its reason is that Team, Enterprise, Work, Education and individual accounts carry different guarantees about retention, training use and subprocessor handling. The README also asks clinics to settle how privileged and confidential material will be handled: what gets pasted into sessions, where outputs are stored, who has access, how long material is retained, and how student turnover affects access.